Claude Platform on AWS offers fine-grained tool streaming, and so does Microsoft Foundry. The feature delivers a tool's input to the client during generation, with no buffering or JSON validation by the server, which means the received JSON can be incomplete or invalid. For both platforms the route is the Messages API, where the status is Available and all models are covered.